**Linking today's math lesson to prior learning**

What students can already do, and how today builds on it, gets one plain sentence in a math plan, placed beside the code of the prior standard. That pairing is called the Prerequisite. It appears together with a SWBAT and a one-sentence Big Idea, meaning the lesson's enduring understanding. In Anthropic's `k12-lesson-plan-creation` skill, part of the k12-teacher-skills repository, these three items make up the "Learning goal" section.